Yusuf has tested his invoicing plugin for weeks, and it loads fine with no write-up at all. Now he wants it listed publicly, so he plans to add one sentence and a few large code samples.

A Claude plugin loads without a README, but publishing it in Anthropic's directory requires one. The directory shows the README as the listing's description, and validation, the check a submission goes through, blocks a submission that has none.

His one-sentence plan falls short. The README should have at least 40 words, and words inside code blocks don't count toward that number. It should cover three points: what the plugin does, how to use it, and what data it sends. Yusuf writes a short opening summary, a "Use it" section with example requests, and a "Data" section naming what goes to his server.